**Custom headers for user profiles in Claude Code and the Claude Agent SDK**

A custom header is how Claude Code and the Claude Agent SDK send a user profile ID, the `uprof_` value for an end customer:

```text
anthropic-user-profile-id: uprof_011CZkZCu8hGbp5mYRQgUmz9
```

The header covers the entire process, which means each end customer needs a process of their own. Authenticate with a credential from the organization that created the profile, since a claude.ai login isn't the credential to use. Amazon Bedrock users should contact their account team instead of taking this route.